**We call Claude through a cloud provider, not Anthropic directly. Are we locked out of context editing?**

Probably not. Context editing, the feature that selectively clears content such as old tool results and earlier thinking blocks from conversation history, is available in beta on these platforms:

- Claude API
- Amazon Bedrock
- Amazon Bedrock (bedrock-runtime)
- Claude Platform on AWS
- Claude Models on Google Cloud (Anthropic managed)
- Claude Models on Google Cloud (Google managed)
- Microsoft Foundry

The status is the same on every one of them: beta. Both Google Cloud variants are covered, so it doesn't matter whether Anthropic or Google manages your deployment, and teams on AWS have the feature through either Amazon Bedrock or Claude Platform on AWS.